A wedding-planner chat primes `claude-opus-5-6` with its vendor directory at launch, using one storage switch for the entire request. The priming call succeeds, yet the first couple's question still reuses nothing.

That switch is automatic caching, a top-level `cache_control` field on the Claude Messages API that puts the cache breakpoint on the last block. In a pre-warm request (`max_tokens: 0`), the last block is the placeholder user message, so the entry is keyed to the placeholder and the follow-up request won't hit it. Pre-warming needs an explicit breakpoint on the last block shared with the follow-up, typically the system prompt or tool definitions. In Python:

```python
client = anthropic.Anthropic()

client.messages.create(
    model="claude-opus-5-6",
    max_tokens=0,
    system=[
        {
            "type": "text",
            "text": "Vendor directory...",
            "cache_control": {"type": "ephemeral"},
        }
    ],
    messages=[{"role": "user", "content": "warmup"}],
)
```

The couple's requests then send the identical system block.